A firm that wants Claude inside its own underwriting, know-your-customer (KYC), risk, or trading systems uses the API. Engineering teams, including ones updating legacy systems, use Claude Code. Those who prefer something ready-made can pick apps like Claude for Microsoft 365 or Claude Enterprise. Anthropic names these as the three main ways to deploy Claude for Financial Services.